Asking Claude for a typed `@Generable` value in Swift works only if the selected model declares structured output among its capabilities. Every compiled-in model constant in the beta Claude for Foundation Models package declares it. Choose a model without that capability and there is no quiet fallback: the call fails, and the package throws `LanguageModelError.unsupportedGenerationGuide`.